**Memo to a budget owner: reading the result of our Claude cost search**

You asked why the saving we report for the Claude-powered app is a single figure from one last run, when each round of the eval-driven search produced its own encouraging score. Here is the reasoning.

The search makes three selections in sequence, and each winner is scored on the very data that picked it. Stacking those scores overstates the combined win. We therefore headline the joint confirm, Step 5 of the search, which re-tests the complete model, prompt and effort configuration at n>=3, on held-out cases if any exist.

That confirm answers to the same three gates as every individual change, all fixed before round 1:

1. The held-out score stays within a quality band around the current configuration.
2. The cost is lower by more than a registered margin.
3. The mechanism we predicted can be seen in the data.

Missing any one means rejection. The third gate explains why some cheaper candidates were dropped along the way. When the bill falls for a reason other than the one we forecast, we treat it as an unexplained confound that will not hold in production.

You also asked about splitting the work across several models. On representative benchmark evals, every measured comparison favored one strong model at the right effort over every team shape, on cost against score. That option is Step 6, the last in the order, reached only through a task-shape preflight and usually not at all. The benchmark finding is a guide to what to expect, and it should be re-measured on our own eval.